**Q: Screenshots and long tool results are bloating our browser agent. The Claude model runs the preserved-thinking check, so rewriting history is risky. Options?**

A: That check compares the conversation as sent, and client-side rewrites of earlier turns invalidate later thinking blocks. Work at the front door first: size tool results and images before the first Claude API request that carries them. For later cleanup, use the server-side edits, context editing and compaction, which don't count as history edits. If your own code has to do the shrinking, two moves stay valid. One is a compaction down to a single summary message that replays nothing earlier. The other is a prune followed by dropping every later thinking block, which costs you that reasoning.